An IT support lead, Owen, gets a ticket from the actuarial team: "We're doing our quarterly reserve review with Claude next week. What has to be set up in Excel and Word?" He had planned to cover only the spreadsheet side.

For the reserve review workflow described by Claude Academy, both add-ins must be installed: Claude for Excel and Claude for Word. Each one handles its own stage. After the initial review conversation in Claude Cowork, the actuary opens the reserve workbook and fixes the flagged formulas in Claude for Excel. The filing narrative is then written in Claude for Word with the filing memo open. The Excel conversation carries into Claude for Word, so the memo draft picks up where the workbook fixes ended. Owen therefore plans to install the two add-ins together.